**Text that Claude Code spell checking skips**

Claude Code's spell checking, which underlines misspelled words in the prompt input, passes over text that looks like code. That covers commands such as `/help`, `@` mentions, URLs, file paths, flags such as `--verbose`, anything in backticks, and words containing digits, underscores, or a capital letter after the first. It also leaves Chinese, Japanese, Korean, Thai, Lao, Khmer, and Myanmar text unchecked.